# Worked Example: Reporting a Schwab Position in Claude for Financial Advisors

This example applies the Schwab read rules from Anthropic's Claude for Financial Advisors plugin to one holding. The figures in the table are illustrative.

Suppose an account has a long securities market value of 100,000, and Schwab returns one security in two rows:

| Type | Quantity | Market value | Percent of account |
| :-- | :-- | :-- | :-- |
| Cash | 1,500 | 15,000 | 0.15 |
| Margin | 979 | 9,790 | 0.0979 |

**Combine the rows.** Schwab lists a security once for each way it is held. The rules have Claude return a single holding, with quantities, market values and percentages added: 2,479, 24,790 and `0.2479`. The `notes` field says which holdings were combined.

**Explain the fraction.** "Percent of account" runs from 0 to 1 and measures a share of the long securities market value, not of the account's total value. `0.2479` means 24.79% of the securities held long. Claude carries it as given, never converts it, and places the position's market value (24,790) and the long securities market value (100,000) beside it.

**Keep Schwab's forms.** Amounts are numbers, but the day change is text, such as `+$8.84(0.77%)`, and is carried unchanged. An unsigned amount in parentheses is a loss or negative amount, carried as given and marked as a loss. A holding period given as a number of days means the lot is short-term, and the other form is a label meaning long-term.

**Attach the time.** Balances come from `schwab-as-list-balances`, even for this one account, because no other balance tool gives an as-of time. That Eastern Time stamp accompanies every balance and position figure. When a figure lacks one, Claude says so and does not substitute today's date.